# Decision guide: serving enterprise customers from one Claude directory listing

Developers of MCP servers often have customers who need more than the public defaults. A single listing in Anthropic's connector directory can still reach customers who require elevated permissions or their own server URL. Two patterns do this, and the choice depends on what differs between customers.

## Some customers need more permissions or special configuration

Choose a listing plus a custom connector. The directory listing carries safe, broadly applicable defaults. Enterprise customers receive a separate URL with elevated permissions or tenant-specific configuration, and they add it as a custom connector, which is a connector that a user or an organization Owner adds to Claude by entering its URL. This is a supported pattern.

Weigh two points before adopting it:

- Claude handles the separate URL as a custom connector, so it can mark that connector's open MCP Apps **Unverified**.
- The developer now offers two ways to connect and should document both of them in the product's own docs.

## Every tenant has its own server URL

Choose one listing with a URL pattern when addresses look like `{tenant}.mcp.example.com`. Users supply their own URL as they connect.

Three limits apply:

- The authentication options available to the server are restricted once it uses per-customer URLs.
- The listing must have the **Verified** label before it can be published.
- Claude doesn't transfer files for it.

## Summary

| Need | Pattern | Limits |
| - | - | - |
| Elevated permissions or tenant-specific configuration for enterprise customers | Directory listing plus a separate custom connector URL | Open MCP Apps can be marked **Unverified**; both paths should be documented |
| Server URL that varies per tenant | One listing with a URL pattern | Limited authentication options; **Verified** required to publish; no file transfers |